**Q: We run Claude Sonnet 5 and want to add tools mid-conversation without breaking the prompt cache. Every 5-series model can do that, right?**

No, Claude Sonnet 5 is excluded. The Claude API's `tool_addition` and `tool_removal` blocks, which change the tool set while keeping the cached prefix valid, work on these models:

- Opus: Claude Opus 4.8, Opus 5, Opus 5.5 and Opus 5.6
- Fable: Claude Fable 5, Fable 5.1 and Fable 5.2
- Mythos: Claude Mythos 5, Mythos 5.1 and Mythos 5.2
- Sonnet: Claude Sonnet 5.5 and Sonnet 5.6
- Haiku: Claude Haiku 5.5

Within the Sonnet family, that means moving to 5.5 or 5.6. The feature is in beta on all of them and needs the header `mid-conversation-tool-changes-2026-07-01` or `inline-tools-2026-09-15`.